`allow` permission rules and the `additionalDirectories` setting in a repository's `.claude/settings.json` are not available in a Claude Code cloud session that runs in an Anthropic-hosted environment. Both need workspace trust, and the session starts without it. Committing the file doesn't change this. Other parts of the same file behave differently: hooks and the `deny` and `ask` rules can apply, under their own conditions, such as the session having started with one repository and none added since.